The `model` parameter of a Claude API request must hold a valid model ID, spelled exactly. A typo in the ID returns HTTP 404 with the error type `not_found_error`, and retrying the same request does not help. `claude-opus-5-6` is one valid ID:

```json
{"model": "claude-opus-5-6"}
```

The same 404 status can also mean an unknown endpoint, or a model that is not available to the caller's organization.